Lower effort settings on Claude Fable 5 remain strong: they perform well and often beat what prior models achieved at `xhigh`. Effort is the control that trades off intelligence, latency, and cost. Two situations call for reducing it. One is a task that completes but takes longer than necessary, and the other is a preference for a quicker, more interactive working style.